**Q: Does it matter who manages Claude on Google Cloud if all I want is to send prompts and get replies? I figured only the version Anthropic runs would have the Messages API.**

Both versions have it. Claude Models on Google Cloud comes in two forms, called Claude Models on Google Cloud (Anthropic managed) and Claude Models on Google Cloud (Google managed). The Messages API, which is the direct prompting interface you are describing, is available for all models on each form.

Messages API availability therefore doesn't separate the two options. They carry the same "Available" status for all models as the Claude API, the three AWS platforms, and Microsoft Foundry.